Picking a pattern from a menu of options is the approach Claude is steered away from when coding a generative artwork in p5.js. The question to ask is how to express the philosophy through code, where the philosophy is the algorithmic manifesto written in the first step of the work. The algorithm is meant to follow from that text and to express the vision for the particular request. Anthropic gives this direction in the algorithmic-art skill, one of the skills in its anthropics/skills GitHub repository.